`capp_` is the prefix of a Bundle's ID in the Claude Tag API (beta, Claude Enterprise organizations only). A Bundle is a named set of access for Claude in Slack. To find the ID, list the organization's Bundles with the Python SDK. The `for` loop fetches more pages automatically as it needs them.

```python
client = anthropic.Anthropic()

bundles = client.beta.organization.claude_tag.bundles.list()

for bundle in bundles:
    print(f"{bundle.id}: {bundle.display_name}")
```